# Briefing: Facility Items on the procedure-coding Skill's HCPCS Level II Checklist

HCPCS Level II codes (one letter plus four digits) cover items that CPT does not. The procedure-coding skill in Anthropic's `anthropics/healthcare` repository lists specific items for Claude to check in the documentation, each with its own trigger.

**Observation.** When a note shows that the patient was placed in, or remained in, hospital observation status, the per-hour observation service is coded. The direct-referral code is added if the patient entered observation with no emergency department (ED) visit beforehand.

**Devices and implants (C-codes).** Hospital outpatient rules code each consumed single-use device separately for catheterization, endoscopy, interventional and implant procedures. The skill names guide wires, introducers or sheaths, diagnostic or guiding catheters, leads, stents, closure or embolization devices and balloons. Since operative prose may say only "sheath placed" or "wire advanced," both the narrative and the supply or implant log must be read.

**Facility-administered drugs (C-codes).** Some injectable drugs given in a hospital outpatient encounter carry a pass-through code. They are found by searching the medication-administration record or nursing notes for IV-push or infusion drugs given during the stay, then matching on the drug's name.

**Specimen collection.** A documented swab or draw by facility staff is coded when the facility bills it separately from the lab test.

**Supplies (A-codes).** Sterile saline, dressings, trays and ostomy supplies qualify when the note or supply record names the specific item dispensed.

**High-throughput infectious-disease tests (U-codes).** These apply when the lab order or result names the specific assay platform.